**Why would a university hand Claude to everyone on campus?**

At Syracuse University, the reasoning came from Chief Digital Officer Jeff Rubin. He told Anthropic that he said early on the university was not just going to adopt AI, but was going to equip its people to use AI effectively. For him that goal meant giving everyone access to Claude. He compared it to the way Syracuse provides Microsoft Office. The rollout reached all students, faculty and staff.